**My spreadsheet has tokens and seconds for each Claude effort level, and `low` wins both columns. Ship it?**

Not on those columns alone. Effort sets how many tokens Claude spends on a response, and a sweep across its levels reports output tokens, thinking tokens and time. Those numbers describe what each level spent. You also need to read the answers to judge whether the `low` replies are good enough for your users.

Check which prompt produced the spreadsheet, too. Anthropic's example asks whether a team of 6 engineers should split a monolith into microservices, and it is meant to be replaced. Substitute real requests from your app, such as actual tickets if the route triages support tickets. Use many of them, compare averages, and read the replies from each level side by side.